Teaching AI Fluency, a Claude Academy course for educators, includes two outcomes tied to a participant's own field. Participants learn to analyze AI's impact on curriculum, pedagogy, and assessment in their discipline. They also learn to create discipline-specific applications of the 4Ds, from the 4D AI Fluency Framework, in collaboration with colleagues.